**matter-workspace command**

The matter-workspace command in the Commercial Counsel plugin of Anthropic's claude-for-legal repository manages matter workspaces:

```
/commercial-legal:matter-workspace
```

Its options are new, list, switch, close and none. It is meant for multi-client private practice only. Each client or matter is isolated in its workspace so that context does not leak across them.